**Q: Firecrawl plugin for Claude: how many tools, and what are they called?**

The Firecrawl plugin's Claude marketplace listing shows 13 tools, each with a name that starts with `firecrawl_`:

- `firecrawl_developer_search`
- `firecrawl_research_inspect_paper`
- `firecrawl_research_read_paper`
- `firecrawl_research_related_papers`
- `firecrawl_research_search_papers`
- `firecrawl_search`
- `firecrawl_find_tools`
- `firecrawl_scrape`
- `firecrawl_search_feedback`
- `firecrawl_gov_search`
- `firecrawl_agent`
- `firecrawl_agent_status`
- `firecrawl_agent_activity`

Four of the 13 share the `firecrawl_research_` prefix and deal with papers, while three begin with `firecrawl_agent`. The remaining six are `firecrawl_developer_search`, `firecrawl_search`, `firecrawl_find_tools`, `firecrawl_scrape`, `firecrawl_search_feedback` and `firecrawl_gov_search`. Firecrawl's tagline in the marketplace is "Search and extract web data."